Shoppers on a used-camera marketplace keep asking two things: can they narrow results to one seller, and whose return terms apply when the site and the seller disagree? Priya, who is building the site's shopping assistant, needs a design for both.

The commerce-merchant-operations skill in Anthropic's anthropics/commerce-agents repository addresses both in its marketplace rules. In a shopping deployment, the seller is a search dimension, carried in `SearchFilters.attributes`, and the components show it. For the second question, `search_policies` results state whose terms they are when platform terms and seller terms differ. Priya therefore carries the seller in `SearchFilters.attributes`, has her components display it, and has `search_policies` results name the owner of the terms. The seller is not marked through the fence that wraps seller content, which has no per-seller label.